An online tutoring company keeps a spreadsheet where an engineer guesses daily token counts for each Claude model from lesson volumes. The guesses never match the bill.

With a credential for the Usage and Cost Analytics API on Claude Platform, the engineer can read the real counts. The token profile comes from `GET /v1/organizations/analytics/usage` with these parameters:

- `group_by[]=model`
- `time_bucket_width=1d`
- `starting_at` and `ending_at`, both on UTC midnights
- `limit=1000`

That request breaks usage down by model and by day, which suits a spreadsheet that tracks daily lesson load. If the engineer wants only totals for the period, leaving out `time_bucket_width` returns one row per model over the whole range. Either read is a report request and consumes no tokens.